**What are my options for letting Anthropic get at our SPIFFE signing keys? I'm sketching the architecture and want to compare approaches.**

Workload Identity Federation for the Claude API gives a SPIFFE trust domain two modes, and you need one of them.

In `discovery` mode, you run an OIDC discovery endpoint on a publicly reachable HTTPS URL, and Anthropic reads the discovery document from there. The URL must satisfy Anthropic's constraints on URL fields. SPIRE users get this endpoint from the OIDC Discovery Provider.

In `inline` mode, you export the trust domain's JSON Web Key Set (JWKS) and register it directly with Anthropic.

Either way, the `iss` claim on your JWT-SVIDs must equal the `issuer_url` of the federation issuer you register.